**The 50-turn cap on verification subagents in Claude Code hooks**

Fifty tool-use turns is the most that a hook's subagent gets in Claude Code while it reads files, searches code or uses other tools to check a condition. Its decision comes back through the `"ok"` and `"reason"` fields, and it has no way to flag an unsatisfiable condition with `impossible`, because that field belongs to prompt hooks. These rules describe the agent hook, configured with `type: "agent"`. It is still experimental and subject to change, so command hooks remain the recommended type for production workflows.